Two people maintain a dental practice's appointment agent: an office manager who adjusts wording in the Claude Console, and a contractor who works from the repository. The contractor's next `ant apply` prints a plan ending in `This plan cannot be applied:` and quits with `refusing to apply`.

That stop protects the manager's work. `ant apply`, the CLI command that syncs files with Claude API resources, does not overwrite outside changes by default. When a tracked resource was edited, archived or deleted anywhere other than the files, the plan gives the reason after that line and the command exits.

Passing `--force` overrides the refusal: it overwrites an edit, or creates a replacement resource. The flag also overwrites whatever other people changed, so the contractor first asks the manager what was altered and copies anything worth keeping into the file before running `ant apply --force`.